Mei-Ling works on a client that writes small programs to call Model Context Protocol (MCP) tools. Her workaround is clumsy: the client calls a tool once, inspects what came back, and only then generates code to process it. She also guesses where a result should be sent from the field it arrived in.

Both habits touch the MCP Core Primitives Working Group's work on tool result shape. That work covers two things. The first is explicit result selection and routing that is independent of format, so that the choice of result and its path are not inferred from how the data is encoded. The second is return types that clients can discover before generating code. These are topics of ongoing proposals, with no target date set in the group's 2026-11-11 charter. Mei-Ling can follow them in the `modelcontextprotocol/core-primitives-wg` repository.